**Zapier for Sales: an overview**

Zapier for Sales is a plugin listed on the Claude marketplace. It works a sales team's leads and deals through Zapier, inside the team's CRM (customer relationship management system, where contacts, leads and deals are recorded). The listing names seven CRMs: Follow Up Boss, Pipedrive, Salesforce, HubSpot, Close, Zoho CRM and LeadConnector.

Four jobs head the listing's description. The plugin can text new leads within minutes. It can log call notes from Plaud, Fathom and Fireflies to the CRM. When someone books a Calendly meeting, it can create a deal, and it can also track proposals in PandaDoc and Docusign. Calls and texts go through Zapier, using Quo, Twilio, RingCentral and Aircall.

There are two ways to run this work. A user can do a task once from a chat, or can set it up as an automation that runs for every new lead or every booked meeting.

The plugin includes six named components:

- `call-logging`
- `lead-lookup`
- `meeting-booked`
- `new-lead-follow-up`
- `proposal-tracking`
- `sales-setup`

Alongside these six, the listing shows one further component, `SessionStart`, which runs when a session starts.